A shipping company's Python job turns Claude spend rows into a readable table for managers. It looks up every project name through Get Chat Project Usage, and all the IDs that start with `chan_` end up blank.

The job is calling the wrong endpoint for those IDs. For project reports from the Usage and Cost Analytics API (beta, header `analytics-usage-cost-2026-08-24`), names for `chan_` IDs come from Get Project Usage. Get Chat Project Usage is not the call to use for them.

After the switch, some blanks can remain. Get Project Usage returns `project_name` as `null`, which is `None` in the Python SDK, in three cases: the project is private, it was deleted, or it has no name. Matching those IDs to names might not be possible, so the table needs a fallback such as printing the raw ID.